**Q: I'm building a multi-step pipeline on the Claude Code Base Action and I need two things. First, machine-readable results rather than prose. Second, some way to pick the same conversation back up later. Does the action give me either?**

It gives you both, through two outputs of `anthropics/claude-code-base-action@beta`. The `structured_output` output is a JSON string containing structured output fields when `--json-schema` is provided in `claude_args`, the input that passes additional arguments directly to the Claude CLI. Add that flag to get your machine-readable results. The `session_id` output is the Claude Code session ID, and it can be used with `--resume` to continue that conversation.